Duplicated logic in a change from Claude Fable 5.2 can trace back to something the prompt said, or left unsaid. When Anthropic ran the model on small coding tasks, it tended to build on the existing structure, accepting duplication, under two prompt conditions: the code base was described as belonging to someone else, or the prompt gave no owner at all. The variable behind this is code ownership, which the model watches closely when it edits.